A team that wants Claude to pull up a Jira issue, add a comment to it, change it, or look through Confluence pages from a channel needs Atlassian Cloud connected to Claude Tag. These abilities are available in the channels where that connection is turned on. Because Jira and Confluence on one Atlassian site share one credential, the admin supplies it once, through the entry named **Jira & Confluence** in Claude Tag's connector list.